**I'm writing a thin HTTP client for memory stores on Amazon Bedrock. Which Anthropic-specific headers does the memory delete call take, and what values should I put in them?**

The beta Delete a Memory endpoint of the Claude API on Amazon Bedrock accepts two such headers, and both are optional. `anthropic-version` is a string, and `anthropic-beta` is an array of AnthropicBeta values. Anthropic's curl example for `DELETE /anthropic/v1/memory_stores/{memory_store_id}/memories/{memory_id}` sends these:

```
anthropic-version: 2026-10-21
anthropic-beta: managed-agents-2026-04-01
```

Neither header carries credentials. In that same example, authentication comes from AWS SigV4 signing together with an `x-amz-security-token` header that holds the AWS session token.